A staff engineer evaluating a tool that turns tickets into proposed code wants to know whether its maker has reported any benchmark results. The tool is Factory's Code Droid, an AI-powered system that takes a ticket from a project management system such as Jira or Linear and creates a pull request. Anthropic's Factory case study points to a technical report from Factory, recent at the time of the case study, in which the Code Droid delivered state-of-the-art performance on software engineering benchmarks. Two qualifications belong in the engineer's notes. The result comes from Factory's own report, and the case study describes the Code Droid there as powered in part by Claude.